**Scholar Gateway by Wiley connector for Claude**

Scholar Gateway by Wiley is one of the scientific research and discovery connectors in Claude for Life Sciences. A connector links Claude directly to an outside platform or database. This one provides authenticated access to the most relevant snippets of scientific research papers, which can then be used within Claude.